**With a Claude apps gateway, all Claude Code telemetry is routed through the gateway, so sessions started by Claude Desktop do that too, correct?**

Not automatically. Redirecting exports to the gateway is the default for terminal sessions signed in through `/login`. In the embedded Claude Code sessions that Claude Desktop launches, the CLI sends its telemetry exports to whatever `OTEL_EXPORTER_OTLP_ENDPOINT` is configured.

The gateway session token follows a narrower rule. The CLI attaches it to those exports only when the configured endpoint points at the gateway itself, so a collector at any other address receives the exports without that token.